**When did the model parameter get an enum in Anthropic's TS SDK? I assumed it was March 2024.**

There was an earlier step than the one you're thinking of. Version 0.5.7 of the Anthropic TypeScript SDK, released on 2023-07-19, added a flexible enum to the model param, the parameter that names which model a request uses. An enum is a type that lists a set of known values. The March 2024 change you recall was a separate one: version 0.17.0, released on 2024-03-06, added an enum to the model param for messages. So the flexible enum dates from July 2023, and the messages enum followed in March 2024.